**I pictured a Claude Skill as a single block of text. Someone told me it's a folder. Who's right?**

The folder description is the accurate one. With Agent Skills, Claude operates in a virtual machine that has filesystem access, and a Skill exists there as a directory. That directory can contain instructions, executable code, and reference materials. A good mental model is the onboarding guide you'd create for a new team member, with the how-to steps, the tools, and the lookup material organized together. Using the VM environment is what lets Skills provide capabilities beyond what's possible with prompts alone, since a Skill can carry code that runs and files that Claude reads.